Tomás coaches a community rowing club and built a simple web dashboard for the training schedule. It has no sign-in screen, and he would like only club members to reach it. Members already have Google or Microsoft accounts.

The ngrok plugin for Claude lists this among the things a user can ask for. According to its Claude marketplace listing, a user can ask Claude to "put Google/Microsoft login or an IP allowlist in front of any app." That gives Tomás two options. One is a Google or Microsoft login placed ahead of the dashboard. The other is an IP allowlist, meaning a list of network addresses that are allowed through. With the plugin added, he could write to Claude: "Put Google login in front of my training dashboard."